During a weekly planning call, five support leads fill in the same priorities board. Each time someone adds a card, they say "okay, refresh now," and everyone else reloads the page to see it. Hamid, who made the board with Claude, wants that ritual gone.

The board is a custom artifact, an interactive page Claude built from scratch, shared with the team and saving their entries. Seeing each other's changes as they happen, without reloading, is something to ask Claude for. Hamid returns to the conversation and writes, "Make it so we see each other's changes on this board as they happen, without reloading."

For the leads to add cards themselves, Hamid also has to have given them more access in Share, because people he adds can only comment at first. Saving entries needs a paid plan.